A test automation engineer plans to catch unsafe mixes of settings by looping over every pair, then every triple. With a long options list, the loop quickly grows past anything she could finish.

The Claude Security plugin for Claude Code avoids that approach in its Configuration Interaction Audit, stage 3 of the attack-surface-analysis skill. The combination space over N options is exponential, so Claude is told never to enumerate option tuples. Joint effects arise where code connects option values, so candidate combinations are derived from the code in two places. The first is the guard conditions at security enforcement points, the locations where a check actually executes. The second is the places where option values meet.

Working this way turns the analysis from exponential in option count into linear in enforcement points and code connections.